The Brex listing in the Claude marketplace describes separate benefits for two groups once Brex is connected to Claude. Finance teams, it says, monitor compliance and run powerful queries. Employees get three things: personalized memo guidance, policy answers and status updates. These claims are the listing's own description of the integration, which appears under the tagline "Intelligent finance automation".